The engineer who built a shoe manufacturer's internal supplier-email sorter knows the codebase but not when the company was incorporated or who owns most of it. Anthropic's application asks for both.

The Enterprise Frontier Safeguards (EFS, in beta) application, submitted in Anthropic's Verification Portal, is for established organizations that Anthropic can verify from public records. Other teams hold most of the answers, so she should send requests early:

- **Herself:** a government ID and a selfie, needed only if she hasn't verified her identity in the portal.
- **Legal:** the legal name and addresses; the registration country, number and date; and the majority owner, with any record of ownership.
- **Finance:** at least one publicly available figure with its source. Revenue, valuation, funding raised or number of employees all qualify.